The 30 MB payload limit on Agent Platform restricts how large a request to Claude Models on Google Cloud (Google managed) can be. It is measured in megabytes, while the context window is measured in tokens. A request that carries large documents or many images might run into the 30 MB limit first, while its token count is still under the model's token limit.